**Can the host allowlist in a Managed Agents environment permit GET to a host while blocking POST?**

No. A Claude Managed Agents (beta) cloud environment decides network access by host and ignores the operation. Once a host is allowed, the sandbox can send it any request, uploads included: `git push` works, package publishing works, and the request carries whatever credential the command supplies. One exception exists. Go's module services, `proxy.golang.org` among them, accept only some `GET` and `HEAD` requests. For every other allowed host, whether it came from `allowed_hosts` or from `allow_package_managers`, treat it as a place the agent can write to as well as read from.